`mcp_tool` is the value under which Claude for M365 telemetry records the names of connector tools. It shows up in two places in the OpenTelemetry data that the Office add-ins export: on spans, and on the `office_agent.*` log records. An administrator searching exported telemetry for connector activity should look for `mcp_tool` in both.